**My nightly cleanup archives memory stores in Claude Managed Agents, including some it already archived. Will that spam my webhook? Also, can I treat every "created" event as coming from our code?**

It won't spam you. `memory_store.archived` fires when a store is archived, and archiving one that is already archived emits nothing.

The second assumption doesn't hold. In the Managed Agents beta, `memory_store.created` has two triggers: you create a memory store, or an Anthropic-operated process clones one of your existing stores. Write the handler so that it copes with a store ID in `data.id` that your own code never created, and fetch the store to see what it is.